**Saying what an argument should look like**

Devon writes software for a roadside assistance company. His Java alert lookup takes a string named `state` and expects `CA`, not `California`. So far that expectation lives only in a code comment, and he wants it attached to the argument itself.

In a Spring AI Java server for the Model Context Protocol (MCP), a tool is a function the LLM can call with user approval. The `@Tool` annotation describes the method as a whole, and `@ToolParam` describes an individual parameter. Devon places it directly before the parameter's type:

```java
@Tool(description = "Get weather alerts for a US state")
public String getAlerts(
    @ToolParam(description = "Two-letter US state code (e.g. CA, NY)") String state
) {
    // Returns active alerts
}
```

The `description` states the expected format and gives two sample values. This Spring AI setup requires Java 17 or higher and Spring Boot 4.1.x or higher.